Asking for "freshness and the rankings, skip OEE this time" gets a full answer in the reply, in report order, rather than a 150-word summary, although the page can be saved as well. The same holds for a question, a requested record or text to paste. Anything signed or sent, such as a quote, NCR, 8D, RFQ package or email draft, is never shortened either. Claude for Manufacturing's `shared/replies.md` reserves its short-summary rule for requests for the whole report.